The author of a wedding seating planner wants its Claude calls on Amazon Bedrock to go to one fixed AWS region. Her teammates' shells export different values, so she wrote startup code that deletes those environment variables first.

That cleanup is unnecessary with the `anthropic` Python SDK 1.x. `AnthropicBedrock` and `AsyncAnthropicBedrock` choose a region in this order:

1. the `aws_region=` constructor argument;
2. `AWS_REGION` / `AWS_DEFAULT_REGION`;
3. the region configured for the boto3 session / `aws_profile`.

Because the argument ranks first, passing it overrides whatever a shell exports:

```python
client = AsyncAnthropicBedrock(aws_region="eu-west-1")
```

Leaving the argument out hands the choice to the environment variables, and then to the session or profile. When none of the three gives a region, construction raises `ValueError`.